The grant-rfp-writer skill in Anthropic's Small Business plugin reads a solicitation's evaluation section as the published scoring rubric and treats it as instruction. Writing effort is weighted to the point values. The skill's drafting reference gives this sample breakdown:

```
Technical approach       40 pts
Past performance         30 pts
Key personnel            20 pts
Price                    10 pts
```

Its stated concern is that small organizations routinely write the part they find most interesting rather than the one worth the most points, and then lose by a margin the reallocation would have covered.